A public library's cataloging helper assigns subject headings to donated books using about 1,500 tokens of house rules. On Claude Haiku 4.5 those rules were too short to be cached, so the developer padded them with thousands of tokens of filler examples just to qualify.

The padding can go once the helper runs on Claude Haiku 5.5. Its minimum cacheable prompt length is 512 tokens, down from 4,096 on Claude Haiku 4.5. A prompt whose length falls between those two numbers is cached on Claude Haiku 5.5, provided that it sets `cache_control`.

The developer strips the filler, keeps `cache_control` in the request, and confirms that the remaining rules still reach 512 tokens. That count should be taken afresh, since the same text produces approximately 30 percent more tokens on Claude Haiku 5.5 than on Claude Haiku 4.5.